About one hour per deck, compared with the 30 to 40 hours a traditional team would spend researching, producing and reviewing it, is the figure Anthropic's case study gives for presentations at the investment bank OffDeal. No engineering went into the capability: a banker created it by teaching Claude the firm's 20 slide templates, fonts, margins and indentation. CEO Ori Eldarov said hundreds of decks had been made since. The capability is the branded presentation skill of Archie, OffDeal's agent built on the Claude Agent SDK.